**Q: We connected Slack in claude.ai but haven't launched Claude Tag yet. Any risk in bringing the workspace into Terraform at this point?**

There is one, and it concerns spending. A Slack workspace connected in claude.ai stores `enabled = false` until Claude Tag is launched there. If you apply the Anthropic Terraform provider's `anthropic_beta_claude_tag_slack_workspace` resource without `enabled` in `settings`, Terraform clears that stored value. Clearing it can turn Claude on before the claude.ai setup has saved a monthly spend limit for Claude Tag.

The provider's documentation therefore says to check the limit in claude.ai, in Settings under Usage. If Claude should stay off for now, put `enabled = false` in `settings` so the stored value is kept.